# Briefing: Dialect Handling and Deliverables in `/write-query`

**Subject.** The `/write-query` skill is part of the Data Analyst plugin in anthropics/knowledge-work-plugins, a GitHub repository from Anthropic. It writes SQL for a user's specific dialect.

**Choosing the dialect.** Claude is told to ask which dialect the user has only if it is not already known, and then to remember it for future queries in the same session. The list has ten options: PostgreSQL, Snowflake, BigQuery (Google Cloud), Redshift (Amazon), Databricks SQL, MySQL, SQL Server (Microsoft), DuckDB, SQLite and Other. Aurora, RDS, Supabase and Neon fall under PostgreSQL, while Aurora MySQL and PlanetScale fall under MySQL. An answer of Other leads Claude to ask for specifics.

**Applying the dialect.** The query is to use that dialect's syntax and functions, including its date functions, string functions and window syntax. For details, the skill points to a separate skill called `sql-queries`. Claude should also note performance features particular to a dialect, with Snowflake clustering and BigQuery partitioning given as examples.

**Keeping the SQL readable.** The rules ask for comments that explain the "why" of non-obvious logic, consistent indentation and formatting, and each major clause on a line of its own. Tables take meaningful short aliases instead of just `a`, `b`, `c`.

**What the user receives.** The complete query comes first, in a SQL code block with syntax highlighting. A brief explanation follows of what each section or CTE (a WITH-clause step) does. Performance notes on expected cost, partition usage and potential bottlenecks are added if relevant. Modification suggestions show how to adjust for a different time range, a different granularity or additional filters.